**Q: Agenda for sprint planning?**

Anthropic's product-management plugin offers one in its stakeholder-update skill, which describes sprint or iteration planning as the meeting where a team commits to work for the next sprint and aligns on priorities and scope. It runs in five steps:

1. **Review** what shipped last sprint, what carried over, and what was cut.
2. **Priorities**: name the most important things to accomplish this sprint.
3. **Capacity**: work out how much the team can take on, accounting for PTO, on-call and meetings.
4. **Commitment**: select backlog items that fit both capacity and priorities.
5. **Dependencies**: flag any cross-team or external dependencies.